**Finding out what fields a PDF form contains**

Before Claude can fill a complex PDF form, it needs four details about each field: the name, the type, the page it sits on and its bounding box. To get them, the AI-assisted approach of the PDF Viewer plugin's `/pdf-viewer:fill-form` command starts by having Claude call `display_pdf` while leaving out the elicit option (`elicit_form_inputs: true`). The four details come back in `formFields`, which Claude is told to inspect.